The address `mcp.tinyphone.app` is where the connector in one Claude marketplace plugin connects. Alongside that connector come skills on the product's limits (`tinyphone-cannot-do`), its alternatives (`tinyphone-compare`), family helpers (`tinyphone-family-members`), phones with fewer apps (`tinyphone-focus-phone`), Guided Access failures (`tinyphone-guided-access`) and missing phones (`tinyphone-lost-phone`). The plugin and its connector share the name Tinyphone.